**I'm designing a table to store the token usage report. What does one row look like?**

Every element of the `data` array from the Claude API's beta Get Token Usage By Dimension endpoint (`GET /v1/organizations/analytics/usage`) has four fields. `starting_at` and `ending_at` mark the period the row covers, `group` holds the row's dimension values (such as `model` or `workspace_id`), and `usage` holds its token metrics (such as `output_tokens` and `total_tokens`).

Don't expect a row's `starting_at` to echo your request exactly. It is an inclusive RFC 3339 UTC timestamp: the start of the row's time bucket when `time_bucket_width` is set, and otherwise your requested `starting_at` rounded down to the hour.